**Q: We haven't claimed our Team plan's Claude API credits yet. If we buy another seat today and then claim, is the first credit bigger?**

It isn't, if the current billing month has already started. Every monthly credit on a Claude Team plan, the first one included, is based on the seats on the plan at the start of that billing month. A seat you buy today counts toward the following month's credit.

Take a team that began the month with three Standard seats ($20 USD each) and two Premium seats ($100 USD each). Its credit is $260 USD. After it adds one more Premium seat, the next month's credit is $360 USD. The pooled balance is capped at $500 USD a month however many seats you add.